Ready-made projects are Cowork projects that an organization adds to a user's list, which is possible when the organization deploys Claude Desktop with its own model provider. Each user gets a copy of their own and may change, archive or delete it. Deletion is final, because a deleted copy doesn't come back. Later changes from the organization flow into the copy only for as long as the user has left its name, description and instructions unchanged.